**Q: If I ask Claude to show me the document behind a citation in my estate brief, what does it do?**

The estate-and-tax-brief skill in Anthropic's Claude for Financial Advisors plugin tells Claude to list `${CLAUDE_PLUGIN_ROOT}/providers/`. If that directory holds a folder named for the system the citation came from, Claude reads every file in it and follows what those files say about showing cited material. The skill treats this as the advisor's request rather than a data read, so it adds nothing to the brief. When no such folder exists, or the folder has no guidance on this, Claude is to say it can't open the cited material from there and give the citation and link as the brief carries them.